**We have our own odd names for things around the office, like "the carrier file." When Claude writes up one of our routines as a skill, does it translate those into proper business terms?**

It is told to keep your terms. The build-agent skill in Anthropic's Small Business plugin, which builds a named, reusable skill from a task you repeat, instructs Claude not to write in generic business language. The rule's explanation is short: "Their words, or they won't trust it." If you call something "the carrier file," the new skill says carrier file too. The concern is that an owner won't trust a skill full of unfamiliar vocabulary to run unattended.